`curl -u id:secret` is how the author of a radio-ad script writer usually tests a server credential, and she tries it against Anthropic's authorization server. That flag sends an HTTP Basic `Authorization` header, which `auth.claude.com` doesn't read credentials from. The pushed authorization request (PAR) endpoint can even refuse a request that carries one. Appending the secret to the URL is no fix, because credentials in a query string are rejected.

In Claude Platform OAuth (beta, subject to change), a confidential client may authenticate with a client secret by sending `client_secret` in the request body. It takes the place of `client_assertion_type` and `client_assertion`.

```bash
curl https://auth.claude.com/v1/oauth/token \
  -H "Content-Type: application/x-www-form-urlencoded" \
  --data-urlencode "grant_type=refresh_token" \
  --data-urlencode "refresh_token=$REFRESH_TOKEN" \
  --data-urlencode "client_id=$CLIENT_ID" \
  --data-urlencode "client_secret=$CLIENT_SECRET"
```